# Troubleshooting budget scenario charts in Claude chat

These entries apply when you ask Claude, in a chat in the Claude app, to draw several budget scenarios as stacked bars.

**You got three separate charts.** Check how the request was phrased. A comparison view comes from asking for the scenarios "side by side" and requesting a toggle "between dollars and percentages." Ask again with that wording.

**Every category shrank by the same share in the loss scenario.** This is a proportional cut, and it is what Claude draws first. Treat it as a place to begin and not as advice on what to do. You are the one who knows which categories have slack and which consist mostly of fixed costs.

**A fixed cost moved between scenarios.** Tell Claude which categories are fixed. Writing something like "ops is mostly rent" gets that line held constant across the scenarios. Next time, put it in the opening prompt.

**You want to protect one category and see who absorbs the difference.** Look for follow-up buttons with the chart, which can include holding fundraising flat or showing a two-year taper (a loss spread over two years). You can also type the constraint, for example "Rerun Scenario A but hold fundraising at the current dollar amount." The redraw locks that category, spreads the shortfall over the others, and shows where the strain ends up.

**The one-liner seems wrong.** The one-liner is the sentence that opens when you click a scenario. If it places the pain somewhere you would not expect, describe to Claude what you are seeing, and the following version will come closer to what you would present.